**What's the correct loop condition for paging through a long cloud session transcript in the Claude Compliance API?**

Continue until `next_page` is `null`, and ignore how many messages each page holds. The remote session messages endpoint, available to Claude Enterprise organizations, pages with `page` and `next_page`, the same scheme as the remote session list endpoint. Without a `limit` you receive up to 100 messages per page, and you can raise `limit` to a maximum of 1,000.

Counting messages fails because a response has a size limit. When a page reaches that size it ends early, so it can contain fewer than `limit` messages while more of the transcript remains. A loop that exits on a short page can drop the rest of the conversation.